**Inconsistent variable names in Zoom Cobrowse SDK samples**

Not every sample for the Zoom Cobrowse SDK spells the credential variables the same way, so the Zoom plugin's Cobrowse SDK reference advises normalizing the names internally. In that reference, kept under `partner-built/zoom-plugin` in the `anthropics/knowledge-work-plugins` repository, the standard `.env` keys are `ZOOM_SDK_KEY` for identity and `ZOOM_SDK_SECRET` for auth signing. A developer reading sample code may meet shorter forms without the `ZOOM_` prefix. Those aliases, used by some samples, are `SDK_KEY` and `SDK_SECRET`.